**Knowing whether a prompt change helped**

To learn whether an edit to a prompt actually makes Claude's code generation better and more reliable, run the evaluation again after the edit and set the new result against the earlier one. The comparison across iterations carries the real value, because one number alone reveals little. The earlier result, which combines the model grader and code grader scores, serves as the baseline score.